A research software engineer has two piles of work: quick mechanical renames, and a murky performance problem that could send an assistant down several dead ends. She wants to know where a newer model could save the most.

Anthropic's article on Claude Opus 5.5 and context-heavy sessions points to the murky problem. Simple, short, mechanical tasks take the same number of turns, Anthropic said, while longer, harder tasks give Opus 5.5 more potential to avoid burning tokens on the wrong approach. Avoided turns matter because, in Anthropic's words, "A reduced turn is even more cost efficient than a cached token." A cached token, context re-read from cache, is cheaper but still billed. Her renames should take about the same number of turns, and the performance investigation is where Opus 5.5 has room to cut them.